An angel investor reviewing a portfolio company's plan noticed a line that counted $45,000 in software discounts as money in the bank, and she asked the founder whether the number was guaranteed.

It is a maximum. The figure comes from the Claude Startup Stack, a set of partner discounts and credits for members of Anthropic's Claude Startups program, announced October 6, 2026. Anthropic calculated "up to $45,000" as the combined maximum value of all Stack offers at partner list prices as of September 2026. Actual value depends on which offers a company redeems, its plan and its team size. Partners provide the offers and set their terms, and Anthropic warns that a company may not be able to receive or combine all of them. The founder's plan should count only the offers the company can actually use.